**`session.thread_status_terminated` is not an error code**

`session.thread_status_terminated` reports that a thread in a Claude Managed Agents (beta) multiagent session has ended. An unrecoverable error is one reason, and the event is also sent in routine cases: the thread was archived, or it was an advisor consultation thread and the consultation ended. An advisor is a model that the session's primary thread can consult mid-turn for strategic guidance. The event name alone does not establish that anything failed.